When a customer sends a drawing as a PDF, an image or a text extract, the claude-for-manufacturing plugin can generate a model of the part from that drawing's dimensions, tolerances and notes. The resulting geometry estimate records its `origin` as `built_from_drawing`, or as `hand_entered` where an estimator typed it in. In the estimate's `geometry_path` field, this drawing-based route is labeled C2.